**Q: Which contract systems does Claude plug into, and what does each one do?**

A: Anthropic's article "Claude for the legal industry" lists three MCP connectors, the links that let Claude interact with outside systems, under contract lifecycle and drafting. Definely gives live, deterministic access to contract structure, so Claude can resolve definitions, validate cross-references, map dependencies and run structural diffs that show how edits propagate across an agreement. Docusign connects Claude to agreement data to surface key terms like renewal dates and obligations, and to orchestrate agreement workflows from drafting through signature and post-signature management. Ironclad lets Claude access the contract repository and workflows and supports plain-language questions about contracts, with results automatically scoped to each user's permissions.